`std::cout` is the tool that the Zoom plugin's Windows Meeting SDK troubleshooting checklist recommends for producing debug output. Its instruction reads "Add `std::cout` to all callbacks", so the statements are meant to go into every callback in the application, not a selected few. The advice is the second of five steps for unresolved problems in the "Common Issues & Troubleshooting Checklist", which is part of the partner-built Zoom plugin in the GitHub repository anthropics/knowledge-work-plugins.